**How to configure Claude as a study buddy**

This procedure comes from "AI as a learning partner", a 45-minute lesson in the Claude Academy course AI Fluency for Students. The lesson covers the difference between using AI to do work and using it to learn, the 4Ds (Delegation, Description, Discernment, Diligence) applied to learning, an AI learning partner, and a living learning journal that tracks growth over time. The steps below build the learning partner. They take about 15-30 minutes and can be done with Claude or another AI assistant.

**1. Set up the conversation**
- Open a new conversation, or continue the one from Lesson 1 of the course.
- If you start fresh, share the learning context document from Lesson 1.
- Share the video transcripts from lessons 1 and 2, so that the AI understands AI Fluency and your approach.
- Explain that you want a study buddy for ongoing use.
- State that you want help learning, not help completing assignments.

**2. Define its role**

Ask the AI to:
- begin by understanding what you are trying to learn, before it helps;
- ask you questions instead of giving direct answers;
- check your understanding before it moves to a new concept;
- provide practice problems that build on what you are studying;
- point out connections to things you learned earlier.

**3. Test and save**
- Try a real example from your current coursework.
- Watch whether the AI keeps tutoring or slips into just giving answers.
- Adjust the instructions if needed.
- Save the configuration instructions as a conversation guide for future use.